**Where `reply_mode` lives among Claude Tag levels**

`reply_mode`, shown in claude.ai as **How Claude participates**, is stored by Slack channels alone. A workspace object from the Claude Tag API (beta, Claude Enterprise organizations only) always carries it empty:

```json
{"reply_mode": null}
```

Two targets reject any value other than `null` with a `400`: a workspace, and a channel that can't store a reply mode. To change how Claude takes part in conversations through the API, write the value to each channel that is able to store it.